**Chats, tasks, and settings missing after moving to Windows 11**

Earlier chats, tasks, and settings can disappear from Claude Desktop on third-party (3P) on a device that has the MSIX install and was upgraded in place from Windows 10 to Windows 11. The upgraded device works from `%LOCALAPPDATA%\Claude-3p\` and no longer reads the package folder. A backup of every user's data, taken ahead of the upgrade, is the precaution. The older data can still be found in `%LOCALAPPDATA%\Packages\Claude_pzs8sxrjxfjjc\LocalCache\Local\Claude-3p\`.